`Claude Code can't start this session yet` is the title of a dialog that can carry the message that required organization settings, including server-managed settings, couldn't be loaded. As soon as the settings load, the dialog closes and the session starts. Non-interactive mode and background sessions behave differently: there Claude Code prints the message and exits with status 1.